At a budget pause, `user.interrupt` is accepted and then ignored by Claude Managed Agents. The condition is that all of the session's threads are paused at the cap. This TypeScript SDK call is accepted in that state, yet it changes nothing:

```ts
await client.beta.sessions.events.send(sessionId, {
  events: [{ type: 'user.interrupt' }],
});
```

The interrupt is also absent from the session's event list. Continuing the work takes raising or removing the budget.